Once an iOS or macOS app has been registered in the Claude Console for direct Claude API access, the Swift project needs the identifier of that registration. The developer finds it on the app integration's **Overview** tab, where it looks like `clid_...`, and hands this client ID to `.appAttest(clientID:)`. The Xcode target also needs a capability, added under **Signing & Capabilities** and named **App Attest**. Those two edits are the app's share of App Attest setup with the beta Claude for Foundation Models Swift package, which runs on the OS 27 betas.